To learn whether a binder screen recognises proteins known to bind a target and rejects those that do not, controls have to pass through the same protocol as the designs. Anthropic's Binder Gauntlet back-tests did this for the PD-L1 sample target with more sequences than a design session could afford, though without testing a decoy target from PD-L1's fold class. Within the `binder-gauntlet` skill, this exercise is Part A3, "controls through the identical protocol", and it appears as section 1 of `binder-gauntlet/backtests.md`.